A Messages API request that gives Claude Sonnet 4.6 or Claude Opus 4.6 a thinking token budget relies on a deprecated setting on five cloud offerings. The offerings are Microsoft Foundry hosted on Anthropic, the Google managed and Anthropic managed versions of Claude Models on Google Cloud, Claude Platform on AWS, and Amazon Bedrock (bedrock-runtime). The deprecated setting is extended thinking, the one that uses `budget_tokens`.